Fixing the key order only in the follow-up requests of a turn is not enough. Suppose a turn on Claude Models on Google Cloud (Google managed) takes three requests and uses prompt caching. All three bodies need the conversation, the `messages` field, placed earlier than `resumption` and earlier than whichever other top-level fields differ as the turn proceeds. Users of the Python, Go, Java, and PHP SDKs are the exception, as they leave `max_tokens` at one value throughout rather than rearranging anything. This is the request-body ordering rule of Resumable Messages, which is in beta.